For legal research on Lithuania and the EU, the Claude marketplace carries a plugin that searches both court decisions and legislation. The listing's one-line summary reads: "Search case law and legislation across Lithuania and the EU, with verifiable citations." The same listing claims that Claude gets direct access to Lithuania's primary legal sources, along with citations it can verify. The plugin is named Vasara.